Zero means no risk, 1 means low risk, 2 means medium risk and 3 means high risk in Anthropic's graded approach to content moderation with the Claude API. Claude is asked to pick the number according to its confidence that the user's message should be moderated, measured against the unsafe categories supplied in the prompt. A Python caller obtains the number like this:

```python
risk_level, violated_categories, explanation = assess_risk_level(
    comment, unsafe_categories
)
print(f"Risk Level: {risk_level}")
```

The example function whose prompt sets out the scale is `assess_risk_level(message, unsafe_categories)`.